**Where does my own customer ID go when I create a user profile for Linked billing in the Python SDK? And what do I keep from the response?**

Put it in `reference_id`, nested inside `external_user_details`, and pass a `name` next to it:

```python
client = anthropic.Anthropic()

profile = client.user_profiles.create(
    name="Example Customer Inc.",
    external_user_details={"reference_id": "cust_2abc3def"},
)

print(profile.id)
```

A user profile is the record in your Claude organization that stands for one customer. The value to keep is the profile's `id`, which looks like `uprof_01HV9Z`. Store it with the customer's record, because calling `create` again makes another profile even when `reference_id` is identical. Linked billing is a Claude Platform beta, and organizations that Anthropic has limited to billing customers must also send `"access_type": "passthrough"`, which this call leaves out.